An inventor with several patents wants to contribute to the Anthropic SDK for Rust and worries that doing so opens her whole portfolio. Section 3 of the project's Individual Contributor License Agreement v2.2 is narrower than that. She grants Anthropic, PBC and recipients of software it distributes a perpetual, worldwide, non-exclusive, no-charge, royalty-free patent license, irrevocable except as section 3 itself states. It lets them make, have made, use, offer to sell, sell, import, and otherwise transfer the Work, the agreement's term for products Anthropic, PBC owns or manages. The license applies only to patent claims licensable by her that are necessarily infringed by her Contribution alone, or by its combination with the Work to which it was submitted. Claims outside that test are not covered.